**Q: My reporting script always ends ranges at 23:59:59. Will the Claude Enterprise usage report cut off the last second of the day?**

It won't. On the legacy `GET /v1/organizations/analytics/usage_report` endpoint for Claude Enterprise organizations, a timestamp in the last second of a minute counts as the start of the next minute. An `ending_at` of `2026-03-31T23:59:59Z` is read as `2026-04-01T00:00:00Z`. Because `ending_at` is the exclusive end of the range, that covers the whole of March 31.

The same rule applies to `starting_at`, the inclusive start, and to any minute of the day. A `starting_at` of `2026-03-10T09:14:59Z` counts as `2026-03-10T09:15:00Z`, so the range begins at 09:15.